**Customer-managed encryption keys with Google Cloud KMS: scope and prerequisites in Claude**

A customer-managed encryption key (CMEK) setup on Google Cloud KMS has three parts. An administrator creates a key in Cloud KMS, gives Anthropic access to that key, and then puts it to use in one of three products: Claude Platform, Claude Enterprise, or Claude Models on Google Cloud (Anthropic managed).

Three organization-level conditions must hold in Claude before the work begins. CMEK has to be turned on for the organization, the Compliance API has to be on, and Anthropic has to have approved the organization for Access Transparency.

The role that the administrator needs depends on the product:

| Product | Required role |
|---|---|
| Claude Platform | Organization Admin |
| Claude Enterprise | Owner or Primary Owner |
| Claude Models on Google Cloud (Anthropic managed) | `roles/claude.admin` IAM role |

Claude Models on Google Cloud (Anthropic managed) follows the Claude Platform prerequisites, along with every prerequisite that is tied to no particular product. The IAM role takes the place of Organization Admin there, and the administrator opens the Claude Console from Google Cloud.

Each product also adds a planning step. On Claude Platform, the setup needs a workspace that retains data. A new workspace is the ideal choice, since data that already exists remains under Anthropic's key. On Claude Enterprise, CMEK turns some features off and changes others, so the Owner or Primary Owner should know which ones are affected before starting.

Claude Code can carry out the setup when given this prompt:

```text
/claude-api help me configure a customer-managed encryption key with Google Cloud KMS
```